**How to Work with Locations, Scans, and Campaigns in the Local Falcon Plugin**

The Local Falcon plugin in the Claude marketplace is an MCP server that links Claude to a Local Falcon account. The steps below match common jobs to the names of its tools.

**Look up locations.** Two tools deal with locations: `listAllLocalFalconLocations` and `getLocalFalconGoogleBusinessLocations`.

**Run a scan and read the results.** A geo-grid scan tests how visible a business is from dozens of surrounding coordinates at the same time. The tool for running one is `runLocalFalconScan`. Scan reports, which include AI-powered analysis, are reached through `listLocalFalconScanReports` and `getLocalFalconReport`. The scan tools also include `listLocalFalconAutoScans`.

**Set up a campaign.** Local Falcon campaigns are scheduled, and they span multiple locations and keywords. Use `createLocalFalconCampaign` to create one, `updateLocalFalconCampaign` to change it, and `runLocalFalconCampaign` to run it.

**Stop or restart a campaign.** Three tools control a campaign's state: `pauseLocalFalconCampaign`, `resumeLocalFalconCampaign`, and `reactivateLocalFalconCampaign`. Resuming and reactivating are separate tools in the plugin.

**Review campaign results.** Campaigns have their own pair of report tools, apart from the scan report tools. `listLocalFalconCampaignReports` lists the reports, and `getLocalFalconCampaignReport` gets one of them.